`event_origin`, `event_origin_server`, `sdk_host.device_platform` and `sdk_host.tool_name` describe where a `claude_code.host.mobile_simulator.action` event came from in Claude Code's OpenTelemetry output (v2.1.213 or later). `event_origin` is `"sdk_host"` and `event_origin_server` is `"ccd_session"`. `sdk_host.device_platform` is `"ios"` for calls to Claude Desktop's iOS Simulator tools. `sdk_host.tool_name` names the tool the call reached in the `mcp__<server>__<tool>` form, such as `"mcp__Claude_Code_iOS_Simulator__control"`. The event also has all standard attributes, an ISO 8601 `event.timestamp`, and `event.sequence`, a per-process counter for ordering events.